The Pitch plugin for Claude lists several tools for retrieving presentations, templates and media on its Claude marketplace page. They include:

- `get-presentation`
- `get-presentation-slides`
- `get-template`
- `get-template-slides-html`
- `list-templates`
- `get-media`

Five of these six retrieval tools start with `get-` and one starts with `list-`. Pitch is the plugin for creating, editing and sharing presentations from Claude.